Someone picking a Model Context Protocol (MCP) SDK in late 2025 could not easily answer basic questions. Does this SDK support OAuth, sampling or a given transport? How committed are its maintainers to bug fixes, security patches and feature updates? When will it support a new protocol version? No standard way of answering these existed, and that gap motivated SEP-1730, the "SDKs Tiering System" proposal created on 2025-10-29. The proposal describes the design as accepted; later protocol changes appear in the current MCP specification and its changelog.